# Zoom's smaller classic scope groups: Account, AIC, Auto Dialer and Clips

An OAuth scope names a permission that an app holds. The Zoom plugin, a partner-built Claude plugin in anthropics/knowledge-work-plugins, catalogs Zoom's classic scopes by product in a reference based on Zoom's developer docs. Four of its product groups hold only one or two scopes each.

The Zoom Account group concerns data requests, which are requests to export or delete data. Its read scope, `data_request:read:admin`, "Allows viewing and downloading data request information." Three APIs belong to it: Get download link for data access request file, List data request history, and List downloadable files for export data request. The write scope, `data_request:write:admin`, "Allows creation and modification of data requests." It repeats all three read APIs and adds two of its own, Create data (export/deletion) request and Cancel data deletion request, for a total of five. The create API handles both kinds of request, while the cancel API is named only for deletion requests.

Zoom Clips has a single entry, `clips:read:master`, described as "view your subAccount clips info". List all clips is the one API tied to it.

The remaining two groups carry descriptions but no API lists. Under Zoom AIC, `aic_archive:read:admin` is for viewing all users' AIC archive files. Under Zoom Auto Dialer, `dialer:read:admin` is described as "View Dialer" and `dialer:write:admin` as "Manage Dialer". For these three scopes, the short description is all that the reference provides.

Every scope in these four groups ends in either `:admin` or `:master`, and none is listed in a plain form without a suffix.